# Lab exercise: a page full of pop-ups

**Scenario.** You maintain a Python driver for the browser toolset, a beta feature of Anthropic's Python and TypeScript SDKs. During one click, the site opens a second tab and throws five native dialogs, which your driver dismisses. It also attempts two navigations that your driver's request hook blocks.

**Task.** Work out the state report and what Claude learns from it.

**Part A: when the report is requested.** The SDK calls `_browser_state` once the click returns its result. It does so after every call that returns one, even a refused or failed call. The method has to tolerate a messy browser, since any exception it raises, `ToolError` included, becomes a `ToolsetUsageError` and halts the run.

**Part B: tabs.** List both open tabs, and mark exactly one as active.

**Part C: `state_changes`.** This field holds what's new since the previous report. Here that's the opened tab, two refusals and five dialogs. Download events would belong there as well. The refusal and dialog entries are built one per event:

```python
refused = [anthropic.tools.browser.BetaNavigationRefused() for _ in range(2)]
dismissed = [
    anthropic.tools.browser.BetaDialogDismissed(kind=kind, message=message)
    for kind, message in dialogs  # the five pairs your driver recorded
]
```

**Part D: Claude's view.** Refusals and dismissals aren't API state changes, so the SDK renders them as text outside the `browser_state` block:

- One line stands for both refused navigations, and it contains no URL.
- Dialogs one, two and three each get a line.
- Dialogs four and five appear only as a count.

**Check.** If a dialog's message mentions a path on the browser's machine, does the SDK strip it? It doesn't. The path stays in the message that Claude reads.